Why did someone at Anthropic look at your Claude Platform data, and can the record of it be checked? Reason codes answer the first question: find the reason attached to the record and look it up there. The transparency log answers the second, since it is how Access Transparency events are verified. The record in question is the `anthropic_access` event, and its presence in the Compliance API Activity Feed means that a view took place.